**Possible `product` values in Get Connector Usage**

*Building an enum for the connector analytics `product` column. What's the full list?*

There are five values: `chat`, `claude_code`, `cowork`, `office_agent`, and `chat_cowork_unified`. The last one stands for Chat and Cowork unified, meaning Cowork's features inside claude.ai chat. All five are the canonical Cost & Usage product names.

Model the column as optional and nullable, since rows from the beta endpoint `GET /v1/organizations/analytics/connectors` carry `product` only when you pass `group_by[]=product`. If you also filter on it, `chat_cowork_unified` is accepted as a filter value only where Chat and Cowork unified is available. Get Connector Usage is for Claude Enterprise organizations and requires an API key with the `read:analytics` scope.